**What type does `JsonOutputFormat.Schema` expect in the Claude C# SDK? I have no class for the output, only field names and types.**

Supply a `Dictionary<string, JsonElement>` whose keys are the top-level JSON Schema keywords. Each value comes from `JsonSerializer.SerializeToElement(...)`. The format sits inside `OutputConfig` on `MessageCreateParams`, which is how you request structured outputs (a response that follows your schema). Send it with `await client.Messages.Create(...)` on an `AnthropicClient`:

```csharp
var client = new AnthropicClient();

var response = await client.Messages.Create(new MessageCreateParams
{
    Model = Model.ClaudeOpus5_6,
    MaxTokens = 1024,
    Messages = [new UserMessageParam { Content = "Extract the author: Dune, by Frank Herbert." }],
    OutputConfig = new OutputConfig
    {
        Format = new JsonOutputFormat
        {
            Schema = new Dictionary<string, JsonElement>
            {
                ["type"] = JsonSerializer.SerializeToElement("object"),
                ["properties"] = JsonSerializer.SerializeToElement(new
                {
                    author = new { type = "string" },
                }),
                ["required"] = JsonSerializer.SerializeToElement(new[] { "author" }),
                ["additionalProperties"] = JsonSerializer.SerializeToElement(false),
            },
        },
    },
});
```

Every object in the schema needs `additionalProperties` set to `false`, and unsupported features return a 400 error.